The Claude Code GitHub repository's issue list, at https://github.com/anthropics/claude-code/issues, is where to look for known issues when an installation or login problem remains after you've tried the troubleshooting fixes. You can also open a new issue there. A new report should include three things: your operating system, the install command you ran, and the full error output.